**Do I have to fill in the whole state file before a hillclimb baseline?**

*The sample `_state.json` for Claude's `/claude-api hillclimb` workflow has prices, metrics, a goal and more. I have only split my eval cases so far.*

The split is all the file requires. `_state.json` does two jobs in an eval hill-climbing loop (run the eval, change the app, rerun): it stores the loop's state and it configures the report. The split ids are its only mandatory content: `train_ids` for the cases whose transcripts are read while iterating, and `test_ids` for the cases that give the final result.

```json
{ "train_ids": ["case_01", "case_02"], "test_ids": ["case_03", "case_04"] }
```

Fields such as `goal`, `best`, `metrics`, `perf_fields` and `prices` can all be left out.